**Q: We close a lot of deals, and I'd like fewer suggested playbook changes from the commercial-legal plugin. Which setting do I adjust?**

Raise `pattern_threshold`. The practice profile of the commercial-legal plugin (Anthropic's claude-for-legal GitHub repository), the team document that the cold-start interview writes, has a heading called "Playbook monitor settings" with two values:

```
pattern_threshold: 5
lookback_months: 12
```

The playbook is your team's set of contract positions, and the profile's advice on tuning reads: "Increase threshold if your deal volume is high and you want fewer, more confident proposals. Decrease if you want earlier signals." A high-volume team like yours would move the number above 5, while a team that wants earlier signals would go below it. The change is made by editing the profile directly.